**Q: I planned to save a summary once my Claude app's eval tuning loop finishes. Good enough?**

A: No, because a loop that gets interrupted never reaches that final save. Write state after every round instead. In eval hill-climbing (change the app, re-run a fixed eval, repeat), a new session resumes by reading `_state.json` and the per-round `vN/` directories, where `N` is the round number. From those it should be able to pick up exactly where the interrupted session left off. That works only when the state is current as of the last completed round, which an end-of-loop write cannot provide.